Internal rule identifiers are convenient for the team that runs a content scanner, but an employee who sees one after a blocked prompt cannot act on it. When your Inference hooks AI security server denies a request for a Claude Enterprise organization, the message should address that employee in plain words and say what to alter, for instance which type of content has to be removed. Write that guidance into `deny_reason` instead of a code only your team can interpret.